**A colleague told me Harvey can check an agreement against our playbook and hand back a redline. Is that accurate?**

Yes, that matches Harvey's Claude Marketplace listing. The contract review feature of Harvey, the legal AI platform powered by Claude, lets you run any agreement against your playbook, and the listing says it returns a redline in minutes. A redline is a marked-up copy showing proposed changes to the text. The stated benefit is preparation for negotiation. As the listing puts it, "You see what to push on before you get to the table." The timing of minutes is the provider's own claim about the feature.